**Q: Body fields for adding a Workspace member in the Claude API?**

There are two. The Create Workspace Member endpoint (`POST /v1/organizations/workspaces/{workspace_id}/members`) takes `user_id`, a string with the ID of the User you are adding, and `workspace_role`, the role that the new Workspace Member receives.

```json
{
  "user_id": "user_01WxYzAbCdEfGhJkMnPqRsTu",
  "workspace_role": "workspace_admin"
}
```

For `workspace_role`, choose `"workspace_admin"`, `"workspace_developer"`, `"workspace_restricted_developer"` or `"workspace_user"`. The value `workspace_billing` is not allowed in this request. The Workspace itself is not a body field, since its ID is part of the URL path as `workspace_id`.